**Briefing: "Building an AI-native revenue organization"**

**What it is.** On September 15, 2026, Anthropic published "Building an AI-native revenue organization," a guide written for revenue leaders who want to roll out Claude across a sales organization. It is listed under the product Claude Cowork. Its three headline subjects are the setup decisions, a three-phase rollout plan and a framework for measuring ROI (return on investment).

**The problems behind it.** Anthropic says that the same challenges recur in its conversations with revenue leaders:

- Half the team barely touches the AI it already has.
- The best sellers build skills and prompts that no one else uses.
- Leadership has no visibility into usage and spend.

The first complaint concerns adoption, the second concerns work that stays with the person who made it, and the third concerns what management can see.

**The plan it proposes.** The rollout runs in three phases, which the guide names set up, pilot and scale. Alongside the phases it presents the use cases that revenue teams run most, mapped by role.

**What else it contains.** The guide also describes the pitfalls that stall org-wide rollouts, meaning deployments across the whole organization, and it supplies checklists for getting started.